**The async wrapper for Zoom Scribe fast mode**

The async wrapper is the pattern that the Scribe runbook in the partner-built Zoom plugin for Claude prefers when Zoom Scribe fast mode (single-file transcription with an immediate JSON response) is exposed through a hosted browser UI. The browser uploads the file once, the backend returns `202` along with a request ID, and the frontend polls until the job completes. This keeps successful transcriptions from being lost to edge or client timeout races. If the frontend shows `504` while backend logs later show `200`, the runbook says to poll by request ID instead of assuming failure.